**`--skip-tag break-check` in `compare.py`**

Adding `--skip-tag break-check` to `compare.py` in Anthropic's `anthropics/single-agent-loop-kit` lets a newer run of the support-desk example be compared with the 2026-10-08 run on the same twelve tasks:

```bash
--skip-tag break-check
```

The tag `break-check` marks tasks t13 to t19, which exist to notice a change breaking something and were added after that run.